Some of an always-on agent's memory is loaded each time it wakes for a run, and the rest is fetched on demand. One layout that shows this split puts the on-demand material in two folders, `notes/` and `progress/`, while the files `instructions.md`, `index.md`, and `reported.md` come in at the beginning of every run. Writes to memory happen while the run is underway. This directory of files is the sample memory arrangement diagrammed in "Building always-on agents," Anthropic's guide by William Hu.